**`--state` file handling during an `axt-verify` upgrade check**

The `--state` file holds the checkpoint and progress that `axt-verify` saves while verifying the Access Transparency transparency log (beta). When every new event fails at once because its inclusion proof does not reproduce the signed root hash, first check whether your release is the newest. If it is not:

1. Copy the state file.
2. Keep the copy and the output.
3. Run the newest release on the original `--state` file.

Treat it as a security finding if you already ran the newest release or the failures remain after upgrading.